**I ran a batch and uploaded files through Claude Models on Google Cloud (Anthropic managed), yet Cloud Audit Logs has no trace of either. Bug?**

Most likely it's the default setting. In Cloud Audit Logs, each API route belongs to one of two log types, and most routes fall under Data Access logs, which are off until you enable them. That group includes messages, batches, files, skills, models, and Claude Managed Agents resources such as credential vaults.

To start keeping a record of these requests:

1. Open your Google Cloud project's audit log settings.
2. Turn on Data Access logs for `claude.googleapis.com`.
3. Select all the Data Access log types.

Don't pick only one type in the third step. Different routes use different types, so a partial selection leaves some requests unrecorded.